A Claude Managed Agents (CMA) session can get a Kubernetes pod of its own. Something has to poll the environment's work queue with the environment key, obtain a sandbox pod for the session through Kubernetes Agent Sandbox, and pass the pod a secret payload containing the session-scoped token. The work item stays unacknowledged until the pod has collected it. The program doing this job is `cma-dispatcher`, and a Kubernetes namespace runs one instance of it for each CMA environment.